A release coordinator at a publishing house, Daichi, posts a chat alert whenever an editing add-on's last-changed time advances. An editor saved a new build in claude.ai at nine, yet the alert fired later in the morning, and Daichi logged the wrong save time.

His bot watches `updated_at` on the Plugin object from the Plugins API, available only to Claude Enterprise organizations. That RFC 3339 timestamp normally moves on a new version, with an exception. When a version saved in claude.ai waits for its content scan, `updated_at` moves when that version becomes the served version, meaning the one claude.ai serves to members, and not necessarily when it is stored. Daichi stops treating the timestamp as a save time. To notice a stored version earlier, his bot compares `latest_version_id`, the newest version, with `served_version_id`.